**My computer is grayed out in the environment selector in Claude Desktop's Code tab. Hovering says "Disabled by your organization." Did I break something?**

You didn't. That tooltip, **Disabled by your organization**, means your administrator has turned off local sessions, the kind that run directly on your machine.

On Windows, the WSL entry, which runs Claude inside a WSL 2 distribution, gets grayed out in the same manner. Whether WSL is available on managed devices is governed separately from local sessions.

To keep working, pick an SSH or cloud environment, or get in touch with your IT team.